Outdated documentation, tests that don't match, and inconsistently applied standards are the signs of drift in enterprise API work spread over thousands of endpoints. The cause is a manual workflow in which writing tests, generating documentation, updating the OpenAPI spec, and staying in sync with Git are typically handled as separate tasks. This account of a manual, fragmented API lifecycle is the challenge set out in Anthropic's customer case study on Postman.